A product lead at a travel company fills in the standard application security questionnaire for a new booking system made of several AI agents. The form feels incomplete to her, since it was written for ordinary software, and she wants to know which topics are particular to what she is building.

Anthropic's guide "Zero Trust for AI agents," a security framework for deploying autonomous AI agents in the enterprise, covers the security considerations that it describes as unique to agentic systems. Those it names include tool access, autonomous decision-making, context persistence, and multi-agent coordination. The product lead can compare her questionnaire with those four headings and see which ones it never asks about. Multi-agent coordination applies directly to her design, because her system has more than one agent.